Mid-conversation 400 errors keep hitting a gardening-advice chatbot on Claude Mythos 5.2. It drops old plant photos once a size cap is reached, and its cloud platform turns out not to offer the options the developer wanted for testing or softening the failure.

Removing those photos edits earlier messages, which trips preserved thinking: the check that every `thinking` block still matches the history it was produced from. The check runs on cloud platforms even where its controls are missing. On such a platform, the opt-in test of replaying conversations with `drop_block` does not apply.

Recovery from the 400 is strip-and-retry: remove the thinking from the transcript and send the request again. The strip has to be recorded and persisted in the stored conversation, because a stale block fails again on every later request that replays it. The lasting repair is to stop rewriting turns that were already sent.